A finance lead and a team lead may ask for different reports from the same Claude organization. Finance wants tokens consumed and what they cost, which a program gets from the Usage and Cost Analytics API in either a Claude Console or a Claude Enterprise organization. The team lead wants to know about Claude Code use, or about how staff use Claude in Claude Enterprise. That second request goes to a different family, the Analytics APIs.